# Log audit: five numbers to pull from Claude Haiku sessions on Claude Managed Agents

Reference values come from Anthropic's October 7, 2026 runs of 79 scripted tasks on Claude Haiku 4.5 and Claude Haiku 5.5.

1. **Prompts below the caching minimum.** A prompt shorter than the model's minimum cacheable length is not cached. Compare against 512 tokens for Claude Haiku 5.5 and 4,096 for Claude Haiku 4.5. Four in five Claude Haiku 4.5 requests went uncached, none with a prompt above about 4,100 tokens.

2. **Cost share of prompts over 100,000 tokens.** On Claude Haiku 5.5 these pay higher long context prices. About 5% of requests carried 73% of its cost, which is why a price drop of up to 90% from Claude Haiku 4.5 became a token cost drop of about 75%.

3. **Requests per session.** Caching returns less when content is re-read rarely. At a median of 4 requests, most input arrived as tool results on request two or three and got one or two cache reads. The caching factor (cost with all input at the input price, divided by cost with caching) was 1.7 for Claude Haiku 5.5, and again 1.7 in an October 8 run.

4. **Sessions running the same task at once.** The five parallel attempts per task read each other's cache entries. That lifted the factor on recorded counts to 1.9, whereas 1.7 prices every session alone.

5. **Share of requests with thinking.** With no thinking setting or output limit sent, Managed Agents used its own settings for each model. Claude Haiku 4.5 thought in 22% of requests and Claude Haiku 5.5, with effort set to `medium`, in 59%. Those runs compare the models as served rather than at equal settings.